**Q: We'd like to send Cowork and Claude Code telemetry to our own monitoring stack. It still works under the HIPAA configuration, so I take it the events are just metadata and covered by the BAA?**

Both assumptions need correcting. OpenTelemetry export to your own monitoring tools is available while the HIPAA configuration is applied to Claude Code (local mode) and Cowork (local mode) on a HIPAA-ready Claude Enterprise plan, but Anthropic's Business Associate Agreement (BAA) does not cover it. Whatever you export is your organization's responsibility. Cowork events also carry more than metadata: they include session content by default. You can leave that content out of the export.